Sales teams, marketing teams, revenue teams and B2B (business-to-business) commerce teams can get skills that come already built for their work in Claude, combined with the Salesforce MCP Server. That combination of server and prebuilt skills is what the Claude marketplace offers as the plugin called Salesforce in Claude.